**File attachments that outlive the server change**

On Monday, Hannah turned off SFTP on a shared Linux development host. By Wednesday, Mac users reported missing previews in Claude Desktop, while one Windows colleague still attached files as usual. She suspected her change had half failed.

This is expected in SSH remote sessions, where Claude Desktop runs Claude Code on a remote host. With Claude Desktop 4.23118.0 or later, some connections from Windows devices don't use the host's SFTP service for image and document previews, file attachments, the Changes pane, plugins copied from the device, or file downloads. On those connections, the features can keep working for up to seven days after SFTP is turned off or stops working, and longer on a connection that stays open. Hannah shouldn't treat the Windows user's working attachments as proof that SFTP is still running.